**Test plan: retry logic for Claude Messages API 429 responses (Python)**

This plan covers a function that decides what to do with a 429, given the parsed response body and the headers.

```python
def plan_retry(body, headers):
    details = body["error"].get("details") or {}
    is_ramp = details.get("error_code") == "ramp_limit_exceeded"
    wait = headers.get("retry-after")
    return is_ramp, (float(wait) if wait else None)
```

**Case 1: ramp limit.** A ramp limit caps how quickly token usage on a model can grow. On the Messages API its 429 sets `error.details.error_code` to `ramp_limit_exceeded`, and the caller must wait at least the `retry-after` seconds.

```python
def test_ramp():
    body = {"error": {"type": "rate_limit_error",
                      "details": {"error_code": "ramp_limit_exceeded"}}}
    assert plan_retry(body, {"retry-after": "12"}) == (True, 12.0)
```

**Case 2: same type, different cause.** An ordinary rate limit also uses the type `rate_limit_error`. This test catches any implementation that branches on the type, which can't separate the two errors.

```python
def test_rate_limit():
    body = {"error": {"type": "rate_limit_error"}}
    assert plan_retry(body, {}) == (False, None)
```

**Case 3: fast mode.** Requests sent with `speed: "fast"` have rate limits of their own, separate from the standard ones and applying to every model with fast mode. Exceeding one returns a 429 with `retry-after`. Fast mode usage also has ramp limits apart from standard-speed usage of the same model. Verify that the caller keeps its pause timer per model and per speed.

**Case 4: job start.** Feed the scheduler a large backlog on a simulated clock. The test passes if sending begins at a low rate with evenly spaced requests, and fails if the backlog leaves all at once.